Inside a container hosting a Claude Agent SDK application, the process that makes HTTPS calls to api.anthropic.com and writes to local disk is a `claude` CLI subprocess, distinct from your application's own process. The SDK exchanges data with it through stdio. What brings that subprocess into existence is a call to the SDK's `query()` function from your code.